**Q: Surely the operating metrics dashboard sits with the financial performance charts in the initiating-coverage report, and the scenario section is only bull/base/bear?**

It doesn't. In the chart set for Task 4 (Chart Generation) of the initiating-coverage skill, from Anthropic's anthropics/financial-services repository, the Scenario Analysis section holds two charts. One is chart_13, Operating Metrics Dashboard, and the other is chart_14, Scenario Comparison (Bull/Base/Bear).

The Competitive & Market section is the other two-chart group. It contains chart_17, Market Share Breakdown, and chart_18, Competitive Benchmarking. The Competitive Positioning Matrix, chart_16, is listed under Company 101 rather than under Competitive & Market. All of these are among the 25 required charts.